Two executives at a hotel group disagree about their AI agent program. One wants the IT department to run it as an ordinary software rollout, and the other wants to rethink how the business operates. Accenture took a side on this question in Anthropic's 2026 State of AI Agents report: "Companies treating this as a technology implementation challenge will see incremental gains. Those recognizing it as a reinvention imperative will create compounding advantages that become impossible to replicate." By Accenture's argument, the rollout approach still yields gains, but incremental ones. The reinvention approach produces advantages that compound. Accenture's reasoning is that the ceiling on return on investment comes from a company's willingness to redistribute authority, redesign workflows and trust intelligent systems with consequential decisions, rather than from the technology.